Rahul works on the mobile app in his company's monorepo, so out of habit he changes into the app's subfolder and launches Claude Code from there. When Claude tries to stage its edits, Git reports an error of this form:

```
Unable to create '…/index.lock'
```

The likely cause is where the session began. Rahul has Bash sandboxing on, which runs Claude's shell commands in a sandbox and limits the folders they can write to. When Claude Code is started in a subfolder of a Git repository, the repository's `.git` folder can end up outside the writable folders.

He fixes it by restarting Claude Code at the root of the repository. Someone working in a Git worktree would restart at the root of that worktree.